`git checkout` undoes a change from Claude Code that produced an unexpected result. This works because an edit made by Claude Code does not alter the repository's git history: that history remains untouched until the user commits. As long as the unwanted change has not been committed, the user can back it out with this command:

```
git checkout
```